Letting the user choose the look of a page, instead of receiving whatever Claude Sonnet 5 would produce by default, takes a few sentences of prompt. Tell the model to list 4 distinct visual directions that suit the brief. Have it write each one as background hex / accent hex / typeface, followed by a one-line rationale. Then direct it to ask the user for a pick and to implement that direction alone. This pattern, proposing options before building, breaks Claude Sonnet 5 out of its default visual style.